# Code Review: A Claude Opus 5.6 Request Written for an Older Model

A pull request moved this Claude API call, written with the Python SDK, to Claude Opus 5.6 by changing only the model name:

```python
response = client.messages.create(
    model="claude-opus-5-6",
    max_tokens=16000,
    thinking={"type": "enabled", "budget_tokens": 4000},
    messages=[{"role": "user", "content": "What is 27 * 453?"}]
)
```

**Blocking: the budget.** `budget_tokens` fixes a token allowance for thinking, and that shape belongs to older models that predate adaptive thinking. Opus 4.7+ has removed it, along with Sonnet 5+ and Fable / Mythos 5/5.1/5.2, so this call returns a 400. Only deprecation applies on Opus 4.6 and Sonnet 4.6.

**Do not fix it by disabling thinking.** Claude Opus 5.6, Claude Sonnet 5.6 and Claude Opus 5.5 always think, and `{"type": "disabled"}` gets a 400 at every effort level. Either leave `thinking` out or send `{"type": "adaptive"}`, which is equivalent.

**Set depth with effort.** On those three models, `output_config.effort` controls how deeply the model thinks. Its default is `medium`, whereas Claude Opus 5 defaults to `high`. The values are `low`, `medium`, `high`, `xhigh` and `max`.

**Ask for visible thinking if you want to read it.** The `display` setting defaults to omitted on Opus 4.7+, including Claude Opus 5.6, which leaves the thinking text empty. Setting it to `"summarized"` opts in.

Suggested replacement:

```python
response = client.messages.create(
    model="claude-opus-5-6",
    max_tokens=16000,
    thinking={"type": "adaptive", "display": "summarized"},
    output_config={"effort": "high"},
    messages=[{"role": "user", "content": "What is 27 * 453?"}]
)
```